A pet supply store's developer has a Python lookup for orders and wants one script that offers it to her agent together with the standard tools. Her agent runs on Claude Managed Agents (beta) with a self-hosted sandbox, so the lookup becomes a custom tool, a tool her own code runs, served by the Python SDK's `EnvironmentWorker`.

She writes it as an async function decorated with `@beta_async_tool` and adds it after the built-in toolset:

```python
import asyncio
import os
from anthropic import AsyncAnthropic, beta_async_tool
from anthropic.lib.environments import EnvironmentWorker
from anthropic.lib.tools.agent_toolset import beta_agent_toolset_20260401


@beta_async_tool
async def get_order_status(order_id: str) -> str:
    """Look up an order in the internal fulfillment system by order ID."""
    return f"Order {order_id}: shipped"


async def main() -> None:
    environment_key = os.environ["ANTHROPIC_ENVIRONMENT_KEY"]
    environment_id = os.environ["ANTHROPIC_ENVIRONMENT_ID"]
    async with AsyncAnthropic(auth_token=environment_key) as client:
        await EnvironmentWorker(
            client,
            environment_id=environment_id,
            environment_key=environment_key,
            workdir="/workspace",
            tools=lambda env: [*beta_agent_toolset_20260401(env), get_order_status],
        ).run()


asyncio.run(main())
```

The agent's `tools` also needs a `custom` entry named `get_order_status`, and `/workspace` must exist before the script starts.